**Q: A lot of our AI approvals happen in Slack threads and email, and honestly we don't always save the assessments. What will the ai-governance-legal policy-monitor sweep pick up?**

Only structured outputs saved to the configured folder. The sweep in the policy-monitor skill of Anthropic's AI Governance plugin does not read email, Slack or informal decisions. The skill also does not enforce that outputs are saved, so AI impact assessments (AIAs) and triage results that aren't saved to that folder won't be found.

Direct query mode works without saved outputs. In that mode you describe a proposed practice as an argument, and the skill checks it against the current AI policy and use case registry:

```
/ai-governance-legal:policy-monitor "We want to use AI to automatically flag expense reports for review"
```